User turns, assistant turns, content blocks, text blocks and the model all have types in Anthropic's C# SDK, and for a non-beta Claude API call they share a namespace. Importing `Anthropic.Models.Messages` gives `UserMessageParam`, `AssistantMessageParam`, `ContentBlock`, `TextBlock` and `Model`. The import also gives the non-beta `Speed`. Code that calls the beta endpoint through `client.Beta.Messages.*` takes its `Speed` from `Anthropic.Models.Beta.Messages` instead, and aliases keep the two apart in a file that uses both.

```csharp
using NonBetaSpeed = Anthropic.Models.Messages.Speed;
using BetaEndpointSpeed = Anthropic.Models.Beta.Messages.Speed;
```